Everyone on Wei's mobile team can pick up desk sessions from their phones except Wei, who joined last week. His Enterprise organization manages access with custom roles. The feature is Claude Code's Remote Control, which connects the Claude app or claude.ai/code to a session on the user's machine, and for Wei `/remote-control` shows "Remote Control is disabled by your organization's policy".

When it works for others in the organization but fails for one person, roles can be the cause. Under custom roles, Remote Control needs two permissions: the cloud sessions permission and the **Claude Code remote control** permission. Lacking either one produces this error. Wei should ask an Owner to check whether his roles include both. The Owner adds whatever is missing at **Organization settings > Roles**, found at claude.ai/admin-settings/roles.